Two client settings come to mind when a very large local session (run on a user's machine) has to be reread oldest first through the Claude Compliance API. The request timeout is the one to change: set it to 5 minutes or longer for this walk through the pages of `GET /v1/compliance/apps/sessions/local/{session_id}/messages`. Page size is the other, and a smaller `limit` does not reliably prevent the failure. The guidance applies to recovery from the 400 error coded `transcript_page_read_limit_exceeded`.